Daily grading of Claude's alert diagnoses, following `eval/replay.md`, happens in a review channel rather than in the threads where alerts appear. To set this up in Anthropic's oncall-kit, a team edits the alert-watch routine so that its instruction to post in the alert's thread points to `{{#review-channel}}` instead. The kit's `routines.md` template prescribes this edit for the stage it calls the shadow period.